**What `the user declined the request` can and can't tell an app**

`the user declined the request` is the `error_description` on an `access_denied` redirect for four separate causes in Claude Platform OAuth linked billing (beta). A click on **Cancel** is just one. The others are an approval page with no organization to offer, a **Who can link** setting that blocks linking, and a person missing from the **Test users** list of an app that isn't live. The app should report only that linking didn't complete, then ask the person to check their signed-in Claude account and their role in the organization.